**Briefing: Popups and Forms in the Poptin Plugin for Claude**

**What it is.** The Claude marketplace lists a plugin called "Email Marketing & Pop Ups - Poptin" at claude.com/marketplace/plugins/poptin. It covers two areas of Poptin work in Claude: running email marketing campaigns, and managing popups and forms. This briefing concentrates on the second.

**What the listing claims for popups.** Users can compare popup conversion rates by device, and they can pause or resume popups and forms that already exist.

**The skill responsible.** The plugin includes a skill named manage-poptin-popups for inspecting and managing existing Poptin popups and embedded forms. Its description names these operations:

- It renames a popup or form.
- It pauses or resumes one.
- It changes the domain.
- It deletes a popup or form.

**Limits.** The operations above are described for existing items. The skill has a second use, which is to explain the current limits on popup creation and design. A user who wants to know what those limits are can get the explanation through this skill.

**Related capabilities.** The listing also says that users can build audience segments, or groups of subscribers, based on subscriber activity. They can see which campaigns get the most clicks and use those insights to plan their next offer. A marketer reviewing results in Claude can thus look at campaign clicks alongside popup conversion rates by device, then pause an existing popup or resume a paused one.